**What sections does the ai-governance-legal practice profile contain?**

Seven. The AI Governance Practice Profile is the Markdown file that the cold-start-interview skill of the ai-governance-legal plugin (in Anthropic's claude-for-legal repository) writes after interviewing an AI governance team. Its template runs in this order:

1. Company profile
2. Use case registry
3. Impact assessment house style
4. Vendor AI governance
5. AI policy commitments
6. Governance team and escalation
7. Seed documents

Some sections hold subsections. The use case registry includes "Red lines" and "Governance tiers", and the vendor section includes "What we require from AI vendors" and "The one thing".